A research agent on the Claude API is still gathering material when the application's code ends the task, and the user receives nothing. The model never knew a limit was approaching, so it couldn't adjust its pace. This is how a stop behaves when it stands alone, whether it is a task timeout, a call cap or `max_tokens`. Showing the model a count of the same unit, called a signal, alongside the stop works best.